`hasToolUse` is a local flag that records whether a completed turn of the beta tool runner (Claude TypeScript SDK) includes a tool call. It is computed from the final message's content blocks by testing for the type `tool_use`. Read together with `message.stop_reason`, it determines whether the runner may execute the turn's tools: `tool_use` and `pause_turn` proceed, and other values stop the loop.

```typescript
const message = await messageStream.finalMessage();
const hasToolUse = message.content.some((b) => b.type === "tool_use");
if (hasToolUse && message.stop_reason === "end_turn") break;
```